**Odd bug: conversations in my Claude Opus 5.6 app work all day, then ones that run past midnight start failing. The system prompt includes today's date. Why?**

The date is a likely cause. Claude Opus 5.6 has preserved thinking, so each request that returns thinking blocks gets a prefix check: `system`, `tools`, and earlier messages must match what preceded each block. When midnight passes, your system prompt carries a new date, which alters the prefix of the thinking already in the conversation. That thinking becomes invalid, and the next request can fail. Fix it the append-only way. Leave the system prompt exactly as it was when the conversation began, old date included, and tell Claude the new date in a message added at the end.